**I want to delete one route from our Helm-installed Claude Enterprise MCP tunnel. What's the safe way to push that so the route is really gone?**

Remove it in `values.yaml`, then upgrade with the chart version and digest that you recorded, passing the whole file:

```bash
helm upgrade mcp-tunnel \
  oci://us-docker.pkg.dev/anthropic-public-registry/charts/tunnel:<chart-version>@<chart-digest> \
  -n mcp-tunnel \
  -f values.yaml
```

Leave out `--reuse-values`. With that flag, Helm can keep a route that you deleted, which is exactly the outcome you want to avoid. The complete `values.yaml` is what you should pass for any edit, not only route removals.

If your install has a different install name, put it in place of `mcp-tunnel`. If you no longer have the digest, the Helm upgrade options cover that case.